Before choosing a fix for failing long replies in self-hosted Claude Managed Agents, an operator has to know whether replies stream, and an unchanged configuration doesn't always mean that they do. With the `gateway` provider, some formats begin with streaming disabled until someone changes `inference.gateway.streaming`. The formats that start out that way are `bedrock-invoke` and `vertex-raw-predict`.